**Q: I'm new to Allotrope conversions, and linking every computed number back to its inputs feels like extra work. What does it actually get me?**

The field classification guide of the instrument-data-to-allotrope skill, in the Bio-Research plugin from anthropics/knowledge-work-plugins, gives three reasons for linking calculated data in the Allotrope Simple Model (ASM) to the data it came from. The first is audits: you can prove that a value came from specific raw data. The second is debugging: an unexpected result can be traced back to its origin. The third is reprocessing: if an algorithm changes, you know which inputs to re-analyze. The link itself is a `data-source-aggregate-document` on each calculated value, which the guide says to always include.